**Image metadata in Claude vision**

Image metadata plays no part in Claude vision. Claude does not parse or receive any metadata from the images passed to it, and this is true on every model, including Claude Opus 5.6. A prompt that asks about a value stored only in an image file's metadata is asking for something the model never got. An application on the Claude API should not depend on Claude reading such fields from the file.